After his script removes a spending cap, a site reliability engineer wants it to print a line confirming which cap is gone. So far it only echoes the ID that it sent, which proves nothing about the outcome.

The Claude API's beta Delete Spend Limit endpoint, `DELETE /v1/organizations/spend_limits/{spend_limit_id}`, gives him something real to check. A successful call answers with HTTP 200 and a JSON object shaped like this:

```json
{
  "id": "id",
  "spend_limit_id": "spend_limit_id",
  "type": "spend_limit_deleted"
}
```

The `type` field is always `"spend_limit_deleted"`, and `spend_limit_id` holds the ID of the limit that was deleted. His script can verify the status and `type`, then print `spend_limit_id`. The third field, `id`, is deprecated and always repeats the value of `spend_limit_id`, so the confirmation line should not rely on it.